The agentic loop is the cycle that Claude Code follows when it is given a task. It has three phases: gather context, take action, and verify results. These phases blend together instead of running as strictly separate stages, and the cycle repeats until the task is complete. Tools are used throughout, such as file searches to understand the code, edits to make changes, and test runs to check the work.